**Support reply: "The timeline already shows my bottleneck" (Python SDK)**

> My Claude Managed Agents (beta) session finished a dynamic workflow run. The timestamps show the summary phase starting very late. I plan to speed up my custom tool handler. Anything to check first?

Yes: the workflow that the agent wrote for that run. Timestamps tell you when each phase and thread was active. They leave out what the workflow made those phases and threads wait for, so a late start may have a cause other than the one the timeline suggests. Your fix being in client code makes no difference; read the workflow before editing either the client or the agent.

Start with the free reads, namely the phases in `workflow_run.created`, each thread's first input, and the `system` of workflow-defined agents. Then, provided the work is done and you accept one paid turn, ask in the same session:

```python
client.beta.sessions.events.send(
    session.id,
    events=[{
        "type": "user.message",
        "content": [{
            "type": "text",
            "text": "Print the workflow that you started the run with, word for word, in one code block. Do not start another run.",
        }],
    }],
)
```

Send it once by hand; it does not need to become part of your application.

Handle the answer with some care. The agent rewrites the workflow from its context, so you receive its copy rather than a record. Compare the printed phase names with `workflow_run.created` for that same run, remembering that the event keeps only 64 characters of a name. If they don't match, count the workflow as unavailable and describe your fix as an inference from events and threads.